**Design note: how the MCP project bounds private communication**

The Model Context Protocol (MCP) project works in public on its Contributor Discord, yet some subjects are handled out of public view. Its rules mark those subjects narrowly.

**Intake.** A vulnerability enters the project through a security advisory, under the MCP Security Policy. The rule has no exception: a vulnerability is never posted in a public channel. Because Discord channels are public by default, a reporter should not treat an ordinary channel as a place to describe one.

**Response.** A security incident, meaning a CVE or a protocol vulnerability, is one of the reasons a private Discord channel may exist. The other permitted reasons are people and Code of Conduct matters, and coordination that needs an immediate or focused response from a limited audience. Access is restricted to designated maintainers and Community Moderators. Read-only is a separate setting, applied to some maintainer decision channels.

**Lifetime.** The project treats a private channel as an incident room that is temporary. Routine development has no place there. Matters about an individual contributor are allowed to stay private.

**Record.** Technical and governance decisions are written up on GitHub, and a decision record has fixed content: who decided, the context, the options considered, the rationale, and the next steps. Two kinds of change get an additional entry. Specification changes appear in the changelog, and process changes appear in the MCP community pages.